**`budget_tokens` on Claude 4.7 and later**

The thinking parameter `budget_tokens` belongs to the older extended thinking setup in the Claude API. Include it in a request to Claude 4.7 or any later model and the API responds with a 400 error. Its replacement is adaptive thinking, the configuration to adopt on Claude 4.6 and later models, in which effort controls how deeply Claude thinks. The two version numbers differ: the move to adaptive thinking applies from Claude 4.6, and the error for `budget_tokens` starts at Claude 4.7.